In the partner-built Zoom plugin (anthropics/knowledge-work-plugins), the `RecordingControls` React example for the Zoom Video SDK for Web renders its recording buttons only when `isHost && canRecord` is true. With no recording running or paused it offers "Start Recording"; during recording, "Pause" and "Stop"; while paused, "Resume" and "Stop".

```typescript
{isHost && canRecord && (
  <div className="recording-buttons">
    {!isRecording && !isPaused && (
      <button onClick={startRecording}>Start Recording</button>
    )}

    {isRecording && (
      <>
        <button onClick={pauseRecording}>Pause</button>
        <button onClick={stopRecording}>Stop</button>
      </>
    )}

    {isPaused && (
      <>
        <button onClick={resumeRecording}>Resume</button>
        <button onClick={stopRecording}>Stop</button>
      </>
    )}
  </div>
)}
```

The handlers await `startCloudRecording()`, `pauseCloudRecording()`, `resumeCloudRecording()` or `stopCloudRecording()` inside try/catch.